A `Read(…)` rule in `disabledBuiltinTools`, a Claude Desktop configuration key, denies file reads by path in Code sessions. It applies to Claude's file tools, but it covers shell commands only in part. Where the sandbox that Claude Desktop turns on is running, the rule hides a folder from shell commands if it lists that folder by its full path:

```
Read(//srv/keys/**)
```

Elsewhere, some shell commands read a denied file without showing a prompt.